The score for a Claude-powered language tutoring app moved after two prompt changes, but the developer's script overwrites its transcripts on every run. He has the new conversations and nothing to compare them with.

The layout used by the `/claude-api hillclimb` workflow avoids this by giving each round its own `traces/` directory, with one transcript file per rep, meaning per repeated run of a case. These directories are what the analyzer, the step that studies transcripts and proposes the next change, reads between rounds. It is handed only the traces of the train cases.

Since earlier rounds stay on disk, by round 3 the analyzer can diff the same case and rep across versions:

```
baseline/traces/case_17_rep0.json
v2/traces/case_17_rep0.json
```

That comparison shows exactly what behavior changed between the starting point and the second variant. The tutor's developer starts writing transcripts under each round's directory, named `<id>_rep<k>.json`.